With cases pending in both state and federal court, an in-house litigation counsel asks what an automated monitor would actually do with each one and where it would get its data. The `docket-watcher` managed-agent template in Anthropic's anthropics/claude-for-legal repository works matter by matter. For each active matter it pulls new filings since the last check and maps the filing types to candidate deadlines. It then cross-references those against the matter's history and open deliverables. Two outputs result: a docket status report to read and a structured deadline feed. The data comes from two services, with Trellis covering state trial courts and CourtListener / PACER covering federal courts. His state cases would therefore be watched through Trellis and his federal cases through CourtListener / PACER. The deadlines are candidates only, and a licensed attorney verifies each one before it is docketed.